# Design Note: Measurement for Prompt Engineering

**Context.** In Claude Academy's course Claude with Google Cloud's Vertex AI, prompt engineering means taking an existing prompt and refining it for more reliable, higher-quality outputs. The process runs from a basic prompt, through an evaluation of its performance, to the systematic application of engineering techniques. This note describes the measurement side of that process.

**Framework components.** An evaluation framework has three parts, each with its own job.

| Part | Job |
|---|---|
| Dataset generation | Creates test cases that represent real-world scenarios |
| Automated scoring | Evaluates outputs using consistent criteria |
| Performance tracking | Monitors improvements across iterations |

**Report contents.** Most evaluation frameworks generate a detailed report of how each test case performed. Three elements are typical. Individual test case results let you see exactly what the model produced. The scoring breakdown helps you understand why certain outputs scored poorly. The reasoning gives feedback on what is missing or incorrect.

**Using the report.** The detailed feedback points to specific areas where the prompt needs improvement. Read across multiple test cases and look for patterns, because patterns reveal systematic issues as opposed to one-off problems. Suppose a prompt that writes meal plans for athletes is being evaluated. If the reasoning for many cases says that meal timing is missing, the prompt has a systematic gap. If only one case draws that comment, it may be an isolated problem and tells you less about what to change in the prompt.